`context.log(message, "error")` records a failure in the handler of `forward_bugs_to_engineering`, an example one-click action in the TypeScript email-agent demo of anthropics/claude-agent-sdk-demos. The handler's email lookup, AI call, send, labeling and notification all sit in a `try` block. Its `catch` block logs through the `ActionContext` and then returns a result with `success: false` and a message containing `error.message`, without rethrowing.

```typescript
try {
  // fetch, analyze, send, label, notify
} catch (error) {
  context.log(`Failed to forward bug report: ${error}`, "error");
  return {
    success: false,
    message: `Failed to forward bug report: ${error.message}`
  };
}
```